`ValidationException` is the first thing on screen when a developer at a solar-installer proposal calculator tries a Claude model on Amazon Bedrock. The message is about the retention mode. A few minutes earlier, the developer had switched the AWS account so that models storing requests or responses are blocked, and the instinct is to rewrite the payload and retry.

The switch was to retention mode `none`, a step in setting up zero data retention (ZDR), and the call was the test for a model that the `bedrock-mantle` allowed-modes check hadn't found. This error calls for two actions. Set the account back to the mode noted before the change, then contact the Anthropic account team.

On `bedrock-runtime`, the earlier value is what this command showed before the switch:

```bash
aws bedrock get-account-data-retention --region us-east-1
```

Eligible end customers' traffic stays out until the account team confirms that ZDR is on.